# Prompt review: onboarding several vendors in Cowork

A procurement coordinator drafted a prompt for Cowork, the Claude workspace in which Claude handles local files and the browser in a single session.

```text
Open the first vendor document. Copy the contact name.
Open the tracker. Paste the name. Wait for my next instruction.
```

**Comment 1: state the outcome.** The draft dictates individual actions. In Cowork, the prompt should describe the end state, and Claude works out the steps from there.

**Comment 2: include the whole job.** The draft covers only the tracker. One session can also read the contract templates and vendor documents from a folder, generate NDAs (non-disclosure agreements) and MSAs (master service agreements), and fill intake forms in the procurement portal through Claude in Chrome.

**Comment 3: allow parallel work.** Claude runs independent parts of a workflow in parallel, and you can also request this explicitly by asking it to spin up subagents, which handle independent tasks at the same time. Updating the vendor tracker and generating a contract are a suitable pair because neither depends on the other.

**Comment 4: decide things early.** The draft has Claude stopping for further instructions. After a first prompt, Claude may ask how the batch should be handled and then build a plan for review in the sidebar. That front-loading helps the task run from start to finish with fewer interruptions.

**Revised prompt:**

```text
Onboard the new vendors in this folder. For each one, create an NDA
and an MSA from the templates, fill out the portal onboarding form,
and add the details to the vendor tracker. Use subagents to update
the tracker and generate the contracts in parallel.
```